**When a health detail should be kept**

Tom is a retired bus driver training for his first long walk. He has a bad knee, and he mentions it to Claude whenever he asks about routes. He would rather Claude simply kept that in mind, and he asks himself why it wouldn't be among the things it remembers.

The explanation lies in how Claude's Memory feature treats certain subjects. Topics such as health or beliefs stay out of Claude's memory unless the user turns on a setting called "Include sensitive topics in memory". A knee problem is a health matter, so it stays out while that setting is off. If Tom wants such topics to be allowed in, he turns the setting on himself. He can review everything Claude remembers under Topics in Settings > Your Claude, and edit or delete any item.